Only Microsoft Foundry deployments hosted on Anthropic qualify, and even those cannot use `GET /v1/skills/{skill_id}/versions/{version}/content`, the endpoint for downloading a skill version. Within those bounds Foundry is one of four platforms with stable support, alongside Claude Models on Google Cloud (Anthropic managed), Claude Platform on AWS and the Claude API. The feature with this availability is Agent Skills, which extends Claude through packaged instructions, metadata and optional resources.